**Q: My manager keeps asking how we'll know whether the agent did a good job. Does Claude Managed Agents have any notion of "success", or do we build all of that ourselves?**

It has one, and the term to search for is outcomes. Claude Managed Agents lets you define outcomes, and the feature comes with evaluation hooks and success criteria that you configure.

So there are three things to learn: how an outcome definition is written, how the evaluation hooks work, and how the success criteria are configured. All three are covered on the Define Outcomes page of the Managed Agents docs on platform.claude.com. Read that page before committing to a homemade scoring layer, and take the exact configuration shape from it.